**`skillOverrides` in Claude Code**

`skillOverrides` hides or collapses a skill in Claude Code without any edit to its `SKILL.md`. It is an object that maps skill names to values, and Claude Code applies each value to the skill list Claude sees and to your `/` autocomplete. Any settings file can hold it. It is unset by default, so every skill is `"on"`. Overrides don't apply to skills from plugins installed from a marketplace, which you manage through `/plugin`.

```json
{
  "skillOverrides": {
    "deploy": "off"
  }
}
```